`/autocompact 200k` is a Claude Code command for people working on a 1M model who would rather have the auto-compact safety net where it used to be; running it puts the safety net back there. The command requires Claude Code v2.1.221 or later. Lydia Hallie mentions it as a tip in her August 14, 2026 article "Maximizing the value of your Claude Code sessions."

```
/autocompact 200k
```